While writing a new setup script for a hospitality software vendor, a platform engineer finds a colleague's older snippet that manages MCP tunnels through `/v1/organizations/tunnels`. It is tempting to copy it, but she wants the new script to target the address that will last.

MCP tunnels, a research preview, had their management API relocated on June 22, 2026. It moved from `/v1/organizations/tunnels` on the Admin API to `/v1/tunnels` on the Claude API. The new surface used the `workspace:manage_tunnels` WIF scope and this beta header:

```
anthropic-beta: mcp-tunnels-2026-06-22
```

The previous surface remained available during a migration window, so the old snippet was not cut off on the day of the move. For fresh code, the engineer changes three things together: the path becomes `/v1/tunnels`, each request carries the header above, and the script's access includes the `workspace:manage_tunnels` scope.